During variant `v2` of a hill-climbing eval, the Claude app being tested writes a web page for case 3. For that page to reach the report of the claude-api skill's workflow, the runner stores it inside the variant's own directory as `v2/out/case_3.html` and points to it from the assistant turn in the case's trace:

```json
{"role":"assistant","content":"...","attachments":[{"kind":"html","ref":"v2/out/case_3.html"}]}
```

This is an output attachment: an entry of kind `html` in the trace turn's `attachments` list.